`budget_tokens` belongs to manual extended thinking, a mode that Claude Haiku 5.5 doesn't support. A request that uses it returns an error, which makes this a breaking change from Claude Haiku 4.5. The fix is to replace it with adaptive thinking, under which Claude Haiku 5.5 determines when and how much to think. Adaptive thinking is on by default, and the optional `effort` parameter trades response quality against speed and cost.